The manuscript is due Friday, and Lucía still has no schematic of the signaling pathway. She is an immunologist who has been drawing cells and receptors out of circles and arrows in presentation software, and it shows.

Claude for Life Sciences includes a BioRender connector for this situation. A connector links Claude directly to an outside platform so it can be queried in natural language. The BioRender connector searches BioRender's extensive collection of scientific figure templates and icons for relevant content, with the aim of creating figures faster.

Lucía describes what she needs to show, for example a T cell interacting with a tumor cell, and Claude searches the collection for templates and icons that match. She then has relevant scientific artwork to build the figure from, in place of her hand-drawn shapes.